Retirement and deprecation were two separate announcements on the Claude Platform on October 28, 2025, and they concerned different models. The retirement meant that every request to the affected models would return an error from that point, and it applied to the Claude Sonnet 3.5 models. The deprecation announcement made that same day was for Claude Sonnet 3.7.